Before relying on cross-session memory in a sandbox you host yourself, check the platform. With Claude Managed Agents on Claude Platform on AWS or Claude Models on Google Cloud (Anthropic managed), self-hosted sessions can't use memory stores, the beta feature that provides it. Where it is supported, the agent works on a downloaded copy rather than a live mount. That copy is fetched ahead of the agent's tool runs and kept synchronized with the store by the environment worker.